A bedtime-story app asks Claude for one chapter per night and uses a custom stop sequence, a marker chosen by the developer, to end generation. Monitoring flags some chapters as incomplete, although they read well. The cause is a check that accepts only one ending value and raises an alert on all others.

In the Claude API, the `stop_reason` field tells why generation ended, and two of its values describe a stopping point with no follow-up action listed. `end_turn` means Claude finished its response naturally. `stop_sequence` means generation hit a custom stop sequence, which is what this app arranged. The Python check should accept both:

```python
if response.stop_reason in ("end_turn", "stop_sequence"):
    chapter = next((b.text for b in response.content if b.type == "text"), "")
```

Other values differ: `max_tokens`, for example, means the limit was hit and calls for a higher limit or streaming.